**How are the docs laid out inside the Zoom plugin's REST API skill?**

The `build-zoom-rest-api-app` skill, the Zoom REST API reference in the partner-built Zoom plugin of Anthropic's knowledge-work-plugins repository, keeps its documentation in four folders under `rest-api/`:

- `concepts/` explains API architecture, authentication flows and rate-limiting strategy.
- `examples/` holds complete working code for the meeting lifecycle, user management, downloading recordings via webhooks, a webhook server and GraphQL queries.
- `troubleshooting/` has one file on common errors (HTTP codes and Zoom error codes) and one on common issues (rate limits, tokens and pagination pitfalls).
- `references/` contains 39 domain-specific reference files, such as `meetings.md`, `users.md`, `webinars.md`, `recordings.md` and `phone.md`.

`SKILL.md` sits at the top of `rest-api/` and provides the overview, quick start and navigation.